Halfway through a long literature synthesis, a graduate student stopped her Python agent and then watched it begin the work over. She wants long jobs that can continue from where they were.

In the Claude Agent SDK, interrupting a single agent restarts the turn, and so does interrupting a run that uses subagents, the workers a lead agent spawns. A dynamic workflow behaves differently: it is a JavaScript script that Claude writes and the Claude Code runtime executes, and it is resumable within the same session. If a stage fails mid-run, Claude typically relaunches the workflow, and agents that already completed return cached results, so the retry mostly redoes the failed stage. The cost rises accordingly.

She needs `claude-agent-sdk` 0.2.90 or later, the `Workflow` tool in `allowed_tools`, and a prompt asking "use a workflow to…".